**Making a Python helper repeatable**

A lab engineer, Ivan, gets different behavior from the same Python helper on two machines. One resolved a newer library release, and the other runs a different Python version.

The helper belongs to an Agent Skill and declares its dependencies with PEP 723 inline metadata, a TOML block in comments inside the script. Three controls make it reproducible.

First, pin dependency versions with PEP 508 specifiers:

```python
# /// script
# dependencies = [
#   "beautifulsoup4>=4.12,<5",
# ]
# ///
```

Second, use `requires-python` to constrain which Python version runs the script. Third, create a lockfile with `uv lock --script`, the step that gives full reproducibility.

Ivan applies all three. The agent still runs the helper with a single command, `uv run scripts/extract.py`, which creates an isolated environment and installs the declared dependencies.